**Q: The cost audit wants to know which platform our code targets. What are the choices, and does it matter?**

It matters because feature availability varies by platform, and that decides which cost levers are possible at all. A Claude cost-optimization pass distinguishes six targets:

- the first-party Anthropic API
- Claude Platform on AWS
- Claude Models on Google Cloud (Anthropic managed)
- Bedrock
- Vertex
- Foundry

Claude Platform on AWS and Bedrock are separate entries, as are Claude Models on Google Cloud (Anthropic managed) and Vertex, so answering "AWS" or "Google" isn't specific enough. The platform is established up front as part of scope, and it filters the list of levers that the audit considers.